Sessions are stateful resources in Claude Managed Agents (beta), and deleting a transcript is up to you: it persists until you do. That applies to workflow runs, the executions of programs that an agent writes to coordinate many agents. Their data retention status is "not eligible" for zero data retention (ZDR). Self-hosted Managed Agents under Legacy ZDR is the only case excepted from that status.